**`runner/runner.mjs`**

`runner/runner.mjs` is the script that runs inside each Vercel Sandbox in the Vercel self-hosted sandbox quickstart (anthropics/claude-quickstarts). It does three things. First it decodes the sessions token from the `ANTHROPIC_WORK_SECRET` environment variable. Next it builds the Anthropic client with that token. Finally it calls `handleItem()`, the per-item method of the TypeScript SDK's `EnvironmentWorker`, which services the one work item that the webhook function already claimed. The sessions token is scoped to that single session.